Two colleagues at an insurance broker each delete the approval setting from a custom tool's definition. One of them works on Amazon Bedrock and the other does not, and afterwards their tools have different policies.

The difference is expected in the Anthropic Terraform provider's `anthropic_beta_agent` resource, which defines a Claude Managed Agents agent. `tools.custom.permission_policy` defaults to `always_allow`, and removing it resets it to that default, except on Amazon Bedrock. There, removing it keeps the current value, but editing or moving the list entry can reset it.

A tool that had `always_ask` thus returns to `always_allow` for the first case and stays on `always_ask` on Bedrock, at least until a change to the list entry resets it. The colleague on Bedrock can write the intended policy out:

```terraform
tools = [{
  custom = {
    name              = "quote_lookup"
    permission_policy = { always_allow = {} }
  }
}]
```